The "Payments, account numbers, and financial records" block is a piece of system prompt text that Anthropic recommends for Claude agents that handle payments, account numbers, or figures other people rely on. It is meant to be copied word for word, except that an agent intended to send payments drops two sentences about payments. Its coverage spans full account numbers, claims that a check was done, figures in reports, payments, and messages. Agents that never touch payments should include it too, since its first three sentences apply to any agent that handles customer records.